Synthesize Bio's plugin for Claude, which generates and analyzes gene expression data from a "virtual human," provides six tools. In the order its Claude marketplace listing gives them, they are `resolve_sample_metadata`, `analyze_gene_expression`, `get_analysis_results`, `get_saved_analysis_report`, `annotate_genes` and `get_counts_data_url`. These tools belong to a plugin that takes a natural language description of an experiment as its starting point.